**Multiple files or folders in one Cowork link: supported?**

Yes. The Claude Desktop deep link `claude://cowork/new`, which starts a Claude Cowork session, has optional `folder` and `file` parameters, and you can repeat either one to attach more than one item. Each value is an absolute path, URL-encoded. This link attaches two files:

```
claude://cowork/new?file=%2FUsers%2Fme%2Fdocs%2Fnotes.md&file=%2FUsers%2Fme%2Fdocs%2Fplan.md
```

Folders follow the same pattern, with one `folder=` entry per path. Claude Desktop asks the user to confirm each folder before it's used. The Claude Code link, `claude://code/new`, behaves differently: it currently applies only the first `folder` value and doesn't support `file`.